**Product-area skills listed by `zoom-general`**

The `zoom-general` skill of the partner-built Zoom plugin, in Anthropic's knowledge-work-plugins repository, maps several Zoom product areas to their own skills:

| Skill | Used for |
|---|---|
| `zoom-cobrowse-sdk` | Collaborative browsing for support |
| `contact-center` | Contact Center apps and channel integrations |
| `virtual-agent` | Virtual Agent web/mobile chatbot experiences |
| `phone` | Zoom Phone integrations (Smart Embed, Phone API, webhooks, URI flows) |
| `zoom-team-chat` | Team Chat apps and integrations |
| `probe-sdk` | Browser/device/network preflight diagnostics before join |